**What should I watch to learn that somebody re-tagged a chat?**

Read the `claude_chat_tags_updated` activity in the Compliance API's Activity Feed. A chat's `updated_at` might stay the same after a tag change, so an export kept current by that timestamp can miss the edit.

The activity has two limits. It lists only the IDs of the tag keys that changed, prefixed `tkey_`, and never includes a key's text or a value; current values are in the `tags` object from List chats or Get chat messages. Also, moving a chat into or out of a project doesn't record the activity, although the move can change what `tags` shows. Tags are available to eligible Claude Enterprise organizations.